**Q: We run Claude Code across an Enterprise organization. Did 2.1.293 change anything about startup or background syncing?**

It changed both. For Team and Enterprise organizations, Claude Code 2.1.293 improved startup in two ways: policy and managed settings are fetched earlier, and a request that stalls is retried after 3 seconds.

The release also made claude.ai skill syncing less frequent during idle time. While no session is in use, it checks for changes about every 40 minutes, where it previously checked every 10. The longer interval is tied to that idle condition, and the changelog gives it as approximate.